# Lab exercise: predict how many Claude Enterprise members come back

This exercise uses a Claude Enterprise (claude.ai) organization with 75 members and an Enterprise Admin API key that has the `read:members` scope.

## Setup

Put the key in the `ANTHROPIC_API_KEY` environment variable. Admin API requests need the `anthropic-version` header every time, and both tools used here, the Python SDK and the `ant` command-line tool, attach that header and the key without extra code.

## Predict

1. A raw `GET /v1/organizations/users` is sent with no `limit`. How many entries are in `data`?
2. What does this script print?

```python
import anthropic

client = anthropic.Anthropic()

count = 0
for user in client.organization.users.list(limit=20):
    count += 1
print(count)
```

3. The members are listed with `ant` and `--limit` set to 20. How many appear?
4. What `limit` fetches everyone in one raw request?

## Answers

1. Twenty, the default. The response shows `has_more` as `true` and includes `first_id` and `last_id` for paging. A follow-up request may use `before_id` or `after_id`, never both, and paging ends when `has_more` reads `false`.
2. It prints 75. Iterating makes the SDK fetch page after page, newest members first, so 20 is the page size and not a ceiling. Each item has `id`, `email`, `name`, `role` and `added_at`.
3. Twenty. For member and invite lists, the CLI's `--limit` is the total number of results. The same flag means page size on group and role lists.
4. Any value from 75 up to the maximum of 1,000.